`container/Dockerfile` defines the image for the claude-quickstarts Cloudflare Containers demo. It builds on `debian:12-slim` and adds the `ant` CLI, pinned by `ARG ANT_VERSION`, along with `rg`, `git`, `curl` and `jq`. The container runs as a non-root user named `sandbox`. For debugging, `ssh = { enabled = true }` in `wrangler.toml` allows `wrangler containers ssh` into a runner, but the demo's README says to turn that setting off for anything real.